Not every capability on Claude Platform is part of the standard API yet, and requests need a way to reach the ones that are new or experimental. Beta headers serve that purpose. Take higher output speed on Claude Opus 5, which is a research preview: a Messages API request for it must include the beta header that belongs to fast mode, the feature providing up to 2.5x more output tokens per second. The header's value is `fast-mode-2026-02-01`.